Async Python code that gets a coroutine where it expected a parsed message, after moving the `anthropic` SDK from 0.x to 1.x, is missing an `await` on a raw response. Reading the body of a `.with_raw_response` result is asynchronous on 1.x async clients, and the rule covers `read()`, `text()`, `json()` and `parse()`. The class behind this is `AsyncAPIResponse`. Sync code keeps its plain `raw.parse()` call.

```python
raw = await client.messages.with_raw_response.create(...)
message = await raw.parse()  # 0.x wrote raw.parse()
```